**Return early or wait: it depends on the Chat SDK adapter**

With the Slack and WhatsApp adapters of Vercel's Chat SDK, a handler has to ack the platform's webhook in seconds and send its answer afterward through that platform's API. On the web adapter that habit would lose the reply, because the open response stream is the only path back to the browser and it closes when the handler returns. The Chat SDK × Claude Managed Agents quickstart in anthropics/claude-quickstarts runs on web, so it waits for the Managed Agents turn to finish. The code that awaits the turn is in `src/bot.ts`.